**Backreferences, word boundaries and big ranges in strict tools**

A developer pastes a regular expression containing a word boundary into the `pattern` of a tool that has `strict: true`, and the Claude API refuses the request. Strict mode is unable to compile certain features, and a backreference or a large `{n,m}` range would fail the same way. The pattern has to be rewritten in a simpler form. This failure is reported as `Unsupported regex feature in pattern field: ...`, with varying text at the end.